**I thought streaming events from Claude Managed Agents was limited to Anthropic's first-party API. Has that changed, and what beta flag goes with it?**

It isn't limited to the first-party API. The Claude Managed Agents session event stream is offered on four platforms, with beta status on every one of them:

- Claude API
- Amazon Bedrock
- Claude Platform on AWS
- Claude Models on Google Cloud (Anthropic managed)

The feature's beta header is `managed-agents-2026-04-01`. Amazon Bedrock and Claude Platform on AWS are listed as two distinct platforms, and the Google Cloud entry refers specifically to the Anthropic-managed offering. Whichever of the four you pick, you're working with a beta feature.